The Product Hunt plugin for Claude covers publishing as well as research. It addresses two kinds of user: people who have built something new, and people who have found a tool that they think others should know about. Both can share it with the Product Hunt community. The plugin's listing describes this step in one line: "Create and manage launches and hunts right from your assistant."